**curl command to archive a dream on the Claude API**

*What JSON body do I send to archive a dream? A working curl would help.*

No body is needed. The request is an empty POST with the dream's ID (`drm_...`) in the path:

```bash
curl https://api.anthropic.com/v1/dreams/$DREAM_ID/archive \
    -X POST \
    -H 'Content-Length: 0' \
    -H 'anthropic-version: 2026-10-21' \
    -H 'anthropic-beta: dreaming-2026-04-21' \
    -H "Authorization: Bearer $ANTHROPIC_API_KEY"
```

This hides a `completed`, `failed`, or `canceled` dream from the default list and returns the dream object. A `pending` or `running` dream yields a 400 error until you cancel it. Archiving can't be undone, and the Dreams API is in research preview.